# How to Create Your Own Breakout in agent-sdk-workshop

In the `anthropics/agent-sdk-workshop` repository, a breakout is an agent exercise with its own folder under `02-breakouts/`. You can add a sixth breakout for your own use case, and the quick version takes about 5 minutes. These steps use the name `my-agent`.

**1. Copy the starter directory.** The folder `extend/_template` is the starting point for a new breakout. Copy it recursively into `02-breakouts/` under the name you want:

```bash
cp -r extend/_template 02-breakouts/my-agent
```

**2. Configure the agent.** Open `02-breakouts/my-agent/config.py`. This Python file is where you pick the tools the agent uses and write its prompt.

**3. Supply data.** Put some JSON in `02-breakouts/my-agent/data/`, the folder that holds the breakout's JSON data.

**4. Run it.** The `./workshop breakout` command takes the name of the folder you created in step 1:

```bash
./workshop breakout my-agent
```

Collected in one block, the whole sequence reads:

```bash
cp -r extend/_template 02-breakouts/my-agent
# Edit 02-breakouts/my-agent/config.py — pick tools, write a prompt
# Drop some JSON in 02-breakouts/my-agent/data/
./workshop breakout my-agent
```

To use a different name, replace `my-agent` in the copy destination, in the paths you edit, and in the run command. These four steps are the short route, and the recipe `extend/add-a-breakout.md` gives the detailed version of the procedure.